For redaction in Claude's beta Memory Stores API, the target is a memory version, identified by its `{memory_version_id}` within the store given by `{memory_store_id}`. A developer sends the POST method to `/v1/memory_stores/{memory_store_id}/memory_versions/{memory_version_id}/redact`, and the Claude API reference lists this endpoint under the name Redact a Memory Version.